A weekly reset puts the weekly usage limit in Claude back to full, and the change takes effect right away. It belongs to the limit resets that are occasionally given to eligible Claude plans, alongside the five-hour reset and the Fable limit reset. After it is used, the account's weekly limits still reset on their usual day and time.